**`client.Messages.Create`**

`client.Messages.Create` is the method in the Anthropic SDK for C# that sends a message request to the Claude API. Here `client` is an `AnthropicClient`. The method takes a `MessageCreateParams` object describing the request and is called with `await`. Its result can be written to the console with `Console.WriteLine`.

```csharp
AnthropicClient client = new();

MessageCreateParams parameters = new()
{
    MaxTokens = 1024,
    Messages = [new UserMessageParam("Hello, Claude")],
    Model = Model.ClaudeOpus5_6,
};

var message = await client.Messages.Create(parameters);

Console.WriteLine(message);
```